**Dashboard shows `refusal` and `tool_use` on compaction calls. Are those real outcomes?**

*I only expected token problems.*

Both are real. When an on-demand compaction request on the Claude API (beta `compact-2026-09-04`) produces no summary, it returns a 200 with empty `content` and one of five stop reasons:

| `stop_reason` | Meaning |
|---|---|
| `max_tokens` | The summary was cut off |
| `model_context_window_exceeded` | No room for the summarization prompt |
| `refusal` | The summarization call refused |
| `tool_use` | It ended on a tool call |
| `end_turn` | It ended with no text |

Let the reason guide the response: resend with more room, resend with fewer messages (still exactly those of a request already sent), or continue the conversation without a summary.